`content_block_start`, `content_block_delta` and `content_block_stop` track a single content block in a Claude Messages API stream. The first fires when a new block, such as text or `tool_use`, begins. The second carries incremental content for each token or chunk, and the third fires when the block finishes. In raw Server-Sent Events, a text block looks like this:

```
event: content_block_start
data: {"type":"content_block_start","index":0,"content_block":{"type":"text","text":""}}

event: content_block_delta
data: {"type":"content_block_delta","index":0,"delta":{"type":"text_delta","text":"Hello"}}

event: content_block_stop
data: {"type":"content_block_stop","index":0}
```